Suppose a Claude Managed Agents agent should be able to ask for your test suite to run on a given file. You describe that ability and its input, then add the description to the `tools` array of `client.beta.agents.create` (TypeScript SDK, beta namespace), beside the built-in `agent_toolset_20260401` entry. Such a declaration is a custom tool, identified by `type: "custom"`. The array entry looks like this:

```typescript
{
  type: "custom",
  name: "run_tests",
  description: "Run the test suite",
  input_schema: {
    type: "object",
    properties: {
      test_path: { type: "string", description: "Path to test file" },
    },
    required: ["test_path"],
  },
  permission_policy: { type: "auto" },
}
```